The Claude Academy course "Tool use with the Messages API" consists of 9 lessons and takes about 1.5 hours. Eight of them are main lessons, which fix one tool use problem at a time, in order. Most main lessons open with a short video, and each shows how Meridian, a fictional engineering consultancy, fixed one problem. There is one graded quiz, and a learner must pass it to earn the completion badge.